# How to install the reply-capture hook on a Claude Code test runner

These steps prepare a runner for end-to-end tests of a Claude Code self-hosted environment (public beta, Team and Enterprise plans). The capture hook is a Stop hook, a command that runs when Claude finishes a turn, and it saves each final reply to a file that a test script on the same host can read. Use it only on runners that serve a test environment.

1. **Check versions.** The runner needs Claude Code v2.1.224 or later. The machine that runs the test script needs the same minimum for the `--environment` and `--ref` dispatch flags.

2. **Register the hook.** Merge this block into `~/.claude/settings.json` on the runner host:

```json
{
  "hooks": {
    "Stop": [
      {
        "hooks": [
          {
            "type": "command",
            "timeout": 10,
            "command": "\"$CLAUDE_CONFIG_DIR/hooks/e2e-stop-hook-capture.sh\""
          }
        ]
      }
    ]
  }
}
```

3. **Save the script.** Put the capture script at `~/.claude/hooks/e2e-stop-hook-capture.sh` on the same host and make it executable. Both files belong under `~/.claude/` because the runner seeds that directory into every session.

4. **Export `E2E_REPLY_DIR`.** This variable names the directory that receives the reply files. Set it in whatever launches the runner process, such as the systemd unit, the pod spec, or the CI step, and confirm that the directory exists. With the variable unset or the directory missing, the hook does nothing. The test script needs the variable as well.

5. **Start the runner last.** At startup the runner takes a single snapshot of `~/.claude/`. If a runner was already up when you added the hook, restart it, because the hook has no effect until then.